To indent the content of the Claude Code status line, the custom bar at the bottom of the interface, you can add a number of characters of horizontal spacing. Claude Code's interface already has its own built-in spacing, and your amount is added to it, so a value of 2 is a relative indent, not a fixed two characters from the terminal edge. The optional field for this in `statusLine` is `padding`, whose default is `0`:

```json
{"statusLine": {"type": "command", "command": "~/.claude/statusline.sh", "padding": 2}}
```